The `container` parameter of the Claude Messages API is where a request specifies Agent Skills, folders of instructions, scripts, and resources that run through the code execution tool. Its `skills` list holds one entry per Skill. Every entry needs `type` and `skill_id`, while `version` is optional and pins the Skill to a specific version. As a Python SDK argument:

```python
container={
    "skills": [{"type": "anthropic", "skill_id": "pptx", "version": "latest"}]
}
```